**Vaults in three steps: create, fill, attach (Java)**

Vaults hold MCP server credentials in Claude Managed Agents (beta), which keeps secrets such as OAuth access tokens off the agent object. With the Anthropic Java SDK, call `client.beta().vaults().create(...)` first, then `client.beta().vaults().credentials().create(vault.id(), ...)` with a credential for the MCP server's URL. Last, start a session for an existing agent and attach the vault:

```java
var session = client.beta().sessions().create(SessionCreateParams.builder()
    .agent(agent.id())
    .environmentId(environment.id())
    .asyncTools(BetaManagedAgentsSessionAsyncToolsEnabledParams.builder().build())
    .addVaultId(vault.id())
    .build());
```